A cloud engineer named Tobias gets a ticket from the desktop team: "Create a role our staff can use for Claude, and grant no more than it needs." He doesn't want to attach a broad administrator policy and wonders which actions to list.

The role in question is the IAM Identity Center permission set that Claude Desktop on 3P names in the key `inferenceBedrockSsoRoleName` (AWS SSO role name), used for in-app AWS sign-in. The actions it needs depend on where inference runs.

For Amazon Bedrock:

```text
bedrock:InvokeModel*
```

For Claude Platform on AWS:

```text
aws-external-anthropic:CreateInference
sts:GetWebIdentityToken
sts:TagGetWebIdentityToken
```

Tobias's company runs Claude models on Amazon Bedrock, so he grants `bedrock:InvokeModel*` and sends the permission set's name to the desktop team, who enter it as the value of `inferenceBedrockSsoRoleName`.